A cinema chain has five AWS accounts spread over several regions, and the developer of its internal projection-troubleshooting assistant has to say where the storage for Anthropic's safeguards will go.

With Enterprise Frontier Safeguards (EFS), in beta on Claude Platform on AWS, that choice comes before setup starts. The developer picks the cloud account and the region for the Amazon S3 bucket, choosing among the supported AWS regions; Anthropic recommends `us-east-1`. There is one more question for whoever governs the AWS organization: do its resource control policies (RCPs) block outside accounts? Anthropic reads and writes the bucket, so if such a block exists, the team should ask early for an exception for Anthropic's AWS account.